The `-y, --yes` flag on the Claude Code command `claude plugin update` accepts a changed install command without showing the prompt. It applies to a command-source plugin, one whose marketplace declares an install command through a `command` source.

```bash
claude plugin update formatter@my-marketplace -y
```

The flag is required when stdin or stdout isn't a TTY (an interactive terminal), unless you pass `--accept-command` in its place. The two flags can't be used together.